Fine-tuning Claude 3 Haiku in Amazon Bedrock keeps proprietary training data within the customer's AWS environment. Anthropic stated this on July 10, 2024, along with a second point about safety: it says its fine-tuning technique, used to create the customized version of the model, preserves the Claude 3 model family's low risk of harmful outputs.